**Q: Has any named user said how Claude Design fits into their real work?**

Alex Lieberman, cofounder of Morning Brew and Tenex, is quoted in Anthropic's article "Claude Design now stays on brand for daily work." He said: "Anytime I'm working on design directions for Tenex's site, new brand assets, or presentations, Claude Design is the first place I go." Lieberman credited approachable UX combined with strong taste and design instinct for making it a core part of his tech stack. He also said that "the hand-off between Claude Design and Claude Code makes the process of prototype to production seamless."